bridge-stablecoin, a skill in the Circle Skills plugin in the Claude marketplace, builds USDC bridging for either the browser or the server. It does so with Circle App Kit, or with standalone Bridge Kit and CCTP. The skill's description lists support for EVM and Solana browser wallets, for private-key and Circle Wallets adapters, and for bridge events.